**Q: I'm writing my own loop for async tools on the Claude Messages API, and I assumed Claude asks for one tool per response. Can I just grab the first `tool_use` block?**

No, read all of them. Claude can request several tools in a single Messages API response, which is called parallel tool use, and some of those calls can go to async tools, meaning slow tools that your code runs in the background. On a model that supports async tools, one response might ask for a slow `run_tests` call and a quick `list_packages` call together. Your loop would start the test run, answer it with a running result (a `tool_result` indicating that the work continues), and answer the package listing immediately. The SDK's tool runner doesn't support async tools, so this handling lives in your own code.